**Questions and answers on finding and moving issues in the Linear GraphQL API**

The answers here follow the API reference of the linear-api skill in the anthropics/claude-tag-plugins GitHub repository.

*How are unassigned issues found?* Filters place a comparator around each field, in the form `{ field: { op: value } }`. The `null` comparator works on all field types, and `{ assignee: { null: true } }` matches issues that have no assignee.

*Can finished work be left out?* Yes, with `nin`: `{ state: { type: { nin: ["completed","canceled"] } } }`. Along with `in`, `eq` and `neq`, it applies to any field type.

*Which operators are limited by type?* `lt`, `lte`, `gt` and `gte` are for numbers and dates, as in `{ createdAt: { gt: "2025-01-01" } }`. `contains`, `notContains`, `containsIgnoreCase`, `startsWith` and `endsWith` are for strings.

*What finds issues with no labels?* Has-many relations such as `labels` take collection filters. `{ labels: { length: { eq: 0 } } }` selects unlabeled issues, `{ labels: { some: { name: { eq: "bug" } } } }` uses `some`, and the third form is `{ labels: { every: {...} } }`.

*Is there full-text search?* It is provided by `searchIssues(term, first, after, filter, includeComments)`, which also accepts a `filter`. The field `issueSearch(query, first, after)` is an older version of the same idea.

*How does an issue get to "Done"?* The issue's `stateId` is set to the UUID of the workflow state. That UUID is looked up per team with `team { states { nodes { id name type } } }`.